Core Maintainer and Community Moderator appointments in the Model Context Protocol (MCP) project have different approvers under SEP-2148, the MCP Contributor Ladder created on 2026-01-15. Advancement to Core Maintainer, the role with final decision-making authority over MCP's technical direction, is approved by the Lead Maintainers. Advancement to Community Moderator, the first point of escalation for Code of Conduct violations, needs approval from 1 Core Maintainer or Lead Maintainer.